**HTTP 403 from a Plugin version upload**

Of the six specific error codes that a Plugin version upload can produce, one uses status 403. A client calling `POST /v1/organizations/plugins/{plugin_id}/versions` (Create Plugin Version) finds it by reading `error.details.error_code`, where the value is `sandbox_egress_restricted`. Because any method can also return the general HTTP errors, checking that field is how a client confirms the code. The endpoint is part of the Plugins API for Claude Enterprise, unavailable to Claude Platform (Claude Console) organizations and to any organization with HIPAA readiness enabled.